A data engineer gives Claude Code a migration checklist with several steps. He wants something to check the work at the point where Claude would hand control back to him, and to send Claude back to it if items remain.

That point is covered by the Stop hook, an automatic action that Claude Code triggers when Claude finishes responding and would normally wait for the next input. The hook's script can inspect what Claude produced and decide whether the task is truly complete. If it is not, the script returns JSON containing `"continue": true`, which makes Claude keep working. This is useful for multi-step workflows such as his.

Typical uses of the Stop hook are forcing Claude to continue until every checklist item is done, verifying that tests pass, checking that generated code compiles before stopping, and triggering a summary at the end of a session.